**Q: My company owns example.com. Should I namespace our custom MCP metadata keys as `example.com/something`?**

Flip it around. Model Context Protocol (MCP) implementations SHOULD use reverse DNS notation for the prefix of a `_meta` key, so `com.example/` is the recommended form rather than `example.com/`.

Under the 2026-07-28 schema, a valid key in a `_meta` field (where clients and servers attach extra metadata) has two segments, a prefix and a name. The prefix is optional. When you include one, it MUST consist of labels joined by dots (`.`) and end with a slash (`/`). Every label MUST begin with a letter and finish with a letter or digit, while the characters in between may be letters, digits or hyphens (`-`). A label that starts with a digit or ends in a hyphen is therefore invalid.